# Lecture notes: the `thinking` field in a fallback credit retry

Under fallback credit, a Claude Platform beta, a retry on a fallback model redeems the token from a refusal. `thinking` is one of the fields that must match the refused request, and three questions cover what may happen to it.

**1. Did the refused request omit `thinking`?**
Then the retry may leave it out again or send this:

```json
{"thinking": {"type": "disabled"}}
```

The explicit form is unavailable if the same retry leaves out a field because the fallback model rejects it.

**2. Does the fallback model reject the value that was sent?**
The answer depends on the beta of the refused request.

- With `server-side-fallback-2026-07-01`, the retry can leave `thinking` out. The same goes for a rejected `output_config.effort` or `output_config.task_budget`. Delete the field, and don't put a different value in its place.
- With any other token, a rejected setting leaves no retry that redeems, with effort and speed as the exceptions. Send the retry without the token.

Combining the two questions: a request with `server-side-fallback-2026-07-01` omits `thinking` and sets a task budget that the fallback model rejects. The retry removes `output_config.task_budget`, so it must not add `{"type": "disabled"}`.

**3. Does the retry continue partial output?**
Thinking then remains on only if that output ended with a result from a server tool or an MCP tool. After any other ending, the fallback model resumes the text directly.

Amazon Bedrock and Claude Models on Google Cloud (Google managed) return a 400 error for `server-side-fallback-2026-07-01`.